**The `requires_action` to `running` transition and its triggers**

The move from `requires_action` to `running`, in a Claude Managed Agents session with async tools (beta), happens when you answer the last call that waits on you. Four kinds of input can cause it sooner, while other calls still wait: an answer to one call, an accepted message, a message from inside the session (such as a subagent's reply), or an update that removes a waiting call's tool. After such a move, the thread can go idle again with no response from the agent.